**Assistant turns in conversation history**

The assistant turn is Claude's reply in a multi-turn Claude API conversation, and it can contain thinking blocks, which carry the model's reasoning. With current Claude models, including Claude 4.6 and later models and Claude Haiku 4.5, each assistant turn goes back into the history exactly as the API returned it. Thinking blocks stay in the turn, unmodified. New turns are added at the end, and nothing already in the history is rewritten. On models with preserved thinking, editing earlier messages invalidates every later thinking block and can produce a 400 error.